**Is there a beta header or a separate endpoint I need before Claude can run code for me through the API?**

Neither. The code execution tool is a regular entry in the `tools` array of a Messages API request. Give it a versioned `type` and the name `code_execution`. None of the three current versions (`code_execution_20250825`, `code_execution_20260120`, `code_execution_20260521`) requires an `anthropic-beta` header, although the legacy code execution beta headers remain valid opt-ins. With the Python SDK:

```python
import anthropic

client = anthropic.Anthropic()

response = client.messages.create(
    model="claude-opus-5-6",
    max_tokens=4096,
    messages=[{"role": "user", "content": "Use the code execution tool to compute the variance of [4, 8, 15, 16, 23, 42]"}],
    tools=[{"type": "code_execution_20250825", "name": "code_execution"}],
)

print(response.to_json())
```

`code_execution_20250825` covers Bash commands and file operations. Choose `code_execution_20260120` or later for programmatic tool calling or REPL state persistence, neither of which is available on Claude Haiku 4.5.